**Six jobs, one Claude Code feature**

A reviewer needs a pull request explained with annotated diffs. Data already pulled in a session would be clearer as a dashboard. Several design or implementation options should sit next to each other. A long task calls for an investigation timeline that grows as it runs. A teammate would be better served by a link than by output pasted into Slack. A status board should fetch fresh data through MCP connectors whenever it is opened. Each of these is a job for a Claude Code artifact, a live page published from the session to claude.ai.